**Code review question: a teammate wants to delete "CRITICAL: You MUST use this tool when..." from our system prompt. Didn't that line fix a real problem?**

It probably did, on an older model. Wording like that was designed to reduce undertriggering, where a model skips a tool or skill it should have used. Claude Opus 4.5 and Claude Opus 4.6 are more responsive to the system prompt than previous models, so the same emphasis might now push them the other way, into overtriggering: reaching for the tool or skill more than you want.

Your teammate is close to right, but soften the line instead of deleting it. Keep the condition that says when the tool applies and drop the aggressive language:

```text
Use this tool when...
```